Spend broken down by workstream and by type of output, along with a written account of the findings, is what Claude delivers after reading transcripts from a team on a Claude Enterprise plan. The reading covers a sample of the transcripts in the selected scope, which Claude groups before assigning spend to each group. The result of this process is a smart report.